**Q: How do I get past "GitHub isn't connected to your Claude account" in Claude Code? I just want my cloud session to start.**

Connect a GitHub account to your Claude account in one of two ways. You can run this command in Claude Code, which connects your GitHub CLI login:

```text
/web-setup
```

Alternatively, connect an account on the web at https://claude.ai/connect-github.

After connecting, wait a minute and then rerun the command that was refused, such as `/autofix-pr`. These steps cover both causes of the error, which Claude Code shows when you start a cloud session from a local repository and either no GitHub account is connected or the connection has expired.